A logistics startup wants its shipment-monitoring agent to sign in to a carrier's MCP server under the agent's own identity, with no stored secret. The developer has Claude Managed Agents working and asks whether he can switch this on today.

The feature he needs is workload authorization grants (WAG), and it has an access step first. WAG is in beta on the Claude API and is offered only by request. He submits the form at https://claude.com/form/workload-authorization-grants on behalf of his organization, since organization access is required before setup.

Once access is in place, his HTTP requests carry the Managed Agents beta header:

```
anthropic-beta: managed-agents-2026-04-01
```

He sends that header, for example, on the POST request that adds a `wag` credential to a vault. He should also confirm in the carrier's documentation that its MCP server supports WAG.